**Can I confine a WIF management token to our staging workspace?**

*My plan was to bind the token to one workspace so a script managing Workload Identity Federation can't touch anything else.*

A workspace binding won't contain it. The Workload Identity Federation (WIF) endpoints of the Claude Admin API ignore any workspace binding, and the `org:admin` scope that they require grants access to the entire organization. Each request has to carry an OAuth bearer token with that scope. Anthropic grants `org:admin` only to users and service accounts that hold the admin role, so a member or service account without that role can't obtain it. Treat your script's token as organization-wide, whichever workspace it is bound to.